**Q: None of my business tools are hooked up to Claude. I take it the Small Business plugin from Anthropic won't do anything until I connect them?**

A: That isn't the case. Connectors, which link Claude to your tools, are never mandatory for this plugin. Every skill still works with no tools connected, using whatever you give it: a CSV export, a pasted email, an uploaded PDF or plain conversation. The plugin's README puts it this way: "Connectors make it deeper, never mandatory." You can start with files and chat, and connecting tools adds depth to what the skills can do.